**Exceptions to the `slab/` check**

**Q:** Is looking for new objects under `slab/` the universal way to confirm Enterprise Frontier Safeguards (EFS) on Claude Platform? I'm writing a runbook and want one procedure.

**A:** Your runbook needs branches. Watching for new objects under `slab/` or `safeguards-data/slab/` is the check for a bucket that your platform holds, and two cases use something else. First, if another workspace already sends data to your bucket, follow the "Check your setup" procedure in the EFS setup guide. Second, if the customer holds their own bucket, use the check for a linked workspace, which is the workspace that carries that customer's requests. Start the runbook by asking who holds the bucket and whether it already receives data.